**I messaged our domain expert "is case 17 a complaint or a question?" and got no label back. How should I ask?**

Put the case in the question. When someone needs to label or classify a specific case in your Claude app's eval, quote the relevant lines directly instead of citing a number and leaving them to hunt for it. For example:

> The customer wrote: "Third time asking. Where is my order?" Would you label this a complaint or a question?

The expert can answer from the message alone. Quote the lines that bear on the decision, and do the same for each case that needs a label.